# Troubleshooting hooks in the TypeScript Agent SDK

These entries cover hooks in sessions that `query()` starts through the TypeScript Agent SDK.

**Only `SessionStart` and `Setup` hooks appear in the message stream.**
Lifecycle events for those two hooks are always included. Other events need `includeHookEvents: true`, because the option defaults to `false`. Once it is on, look for `SDKHookStartedMessage`, `SDKHookProgressMessage`, and `SDKHookResponseMessage`.

**`includeHookEvents` is on, but a `PreCompact` hook never reports that it started.**
This is expected. `PreCompact` belongs to a set of events, which also includes `Notification`, `SessionEnd`, and `PostCompact`, that never send an `SDKHookStartedMessage`. A progress message does arrive while a command hook that runs longer than a second produces output. A response message for these events arrives only when a background hook finishes.

**A hook script resolves relative paths against an unexpected directory.**
Check whether `projectConfigRoot` is set. That option (Claude Code v2.1.275 or later) holds the absolute path of the trusted checkout that `cwd` is a worktree of. When it is present, hooks start with that directory as their working directory. So do helper scripts such as `apiKeyHelper` and stdio MCP servers. `CLAUDE_PROJECT_DIR` also points there.

**Project settings edited in the worktree have no effect.**
With `projectConfigRoot` set, Claude Code reads project settings and `.mcp.json` from the trusted checkout instead of `cwd`. The same holds for the project's `.claude/` commands, agents, skills, workflows, routines, and output styles. Make the edit in the trusted checkout. `CLAUDE.md` files and `.claude/rules/` are the exception, since they keep loading from `cwd`.